Passengers write to a ferry operator about belongings left on board. The lost-property service is in Rust, and it currently hunts for braces in Claude's reply and hand-parses whatever lies between them.

Structured outputs in the Claude Rust SDK replace that code with a typed call. The pattern has four parts: derive traits on a struct, build the request, call `parse`, and read `parsed_output`.

```rust
#[derive(Debug, Deserialize, JsonSchema)]
struct LostItem {
    item: String,
    sailing: String,
    has_name_tag: bool,
}

let question = MessageParam::user(prompt);
let params = MessageCreateParams::builder()
    .model(Model::ClaudeOpus5_6)
    .max_tokens(1024)
    .messages([question])
    .build();
let response = client.messages().parse::<LostItem>(params).await?;
println!("{:?}", response.parsed_output?);
```

Here `client` comes from `Client::from_env()?` and `prompt` holds the passenger's message. `Deserialize` is from `serde`, and `JsonSchema` is from `schemars`. Two `?` operators appear at the end: one on the awaited request to Claude Opus 5.6, and one on `response.parsed_output`, which yields the deserialized `LostItem`.